# Troubleshooting: Claude Prompt Caching Is On, but Requests Are No Faster or Cheaper

**Symptom.** An application uses prompt caching, the Claude feature that saves the processing work done on a prompt for later reuse, but its requests show no gain in speed or cost.

**Expected behavior.** Requests that use cached content execute more quickly, and the processing that reuses cached work costs less. A request that reads nothing from the cache gets neither benefit. Three causes are worth checking.

**Cause 1: The request being measured is the initial one.**
On the initial request, Claude processes the message and writes its computational work to the cache. The read happens on follow-up requests, when Claude sees the same content again and picks up the saved work instead of starting over. Measure a follow-up request.

**Cause 2: The content changed between requests.**
Exact matches are required. If the application rewords a message or edits a document before sending it again, Claude is no longer seeing the same content. Compare the text of the two requests and send the repeated part unchanged.

**Cause 3: Too much time passed.**
According to the Claude Academy course "Claude with Google Cloud's Vertex AI", the cache only lives for 5 minutes. Check the gap between the initial request and the follow-up, and test again with the two sent close together.

**If none of these can be fixed,** the workload may not suit the feature. Prompt caching is only useful when an application repeatedly sends the same content. Conversational applications and document analysis workflows do this extremely often, while an application that sends fresh, unrelated text every time gives the cache nothing to match.